**Sequence: From Section 8 to the Saved File in Step 4 of the Clinical Trial Protocol Skill**

Step 4 of the clinical trial protocol skill, published in Anthropic's life-sciences GitHub repository, sets an order for Claude to follow.

**First, Section 8** is generated.

**Second, Section 9** is written, drawing on the sample size calculation results.

**Third, Section 10** follows, covering supporting documentation and operational considerations.

**Fourth, Section 11** assembles the references. Using the research data from Step 1, it should hold 30-60 citations in 60-150 lines, sorted by category. Similar clinical trials and background literature are the largest groups, at 10-20 each. FDA guidance documents and regulatory references take 5-10 each, as do device-specific references, which appear only when the intervention is a device. Intervention documentation is the smallest group, at 2-5.

The regulatory group begins with five listed items:

1. 21 CFR Part 50, Protection of Human Subjects
2. 21 CFR Part 56, Institutional Review Boards
3. 21 CFR Part 312 for drugs, or 21 CFR Part 812 for devices
4. ICH E6(R2), Guideline for Good Clinical Practice, November 2016
5. WMA Declaration of Helsinki, 2013

Additional FDA or EMA guidance relevant to the intervention or indication is added after these.

**Fifth, the file is saved.** Sections 8-11 alone go into the new file `waypoints/04_protocol_operations.md`, and Claude is to confirm that it was created.

**Later, in Step 5,** all protocol sections are concatenated.